`are not installed`, in a Claude Code plugin's note about its packages, means that the dependency install can run for this plugin but didn't finish, for example because it failed or timed out. Retry by running the `claude plugin update` command given in the note, or update the plugin from `/plugin`. The output of a failed retry gives the cause. Both routes skip the retry and report the plugin as being at its latest version while `CLAUDE_CODE_DISABLE_NONESSENTIAL_TRAFFIC` is set.

```shell
claude plugin update formatter@my-marketplace
```